Someone can get answers by mentioning `@Claude` in a Slack channel and still be turned away when messaging Claude privately. Claude Tag treats the two differently: a channel mention ignores which seat the sender holds, while a one-to-one DM uses that person's own claude.ai account. For the DM to work, the account must hold a seat with Claude Code included. Enterprise plan organizations have a second route, which is Cowork access on either a **Standard** seat or a usage-based **Chat** seat. Either one counts as a qualifying seat.